`setup init` is the subcommand of the MCP tunnels setup component (Claude Platform, research preview) that prepares a tunnel for use. It first attaches to an existing tunnel, or creates one if no tunnel ID was supplied. It then generates a certificate authority (CA) and a server certificate, registers that CA, and retrieves the tunnel token. Everything it produces is written to the output destination. Under Docker Compose the subcommand is started like this:

```bash
docker compose run --rm setup init --api-url="$API_URL" --output=dir:/path
```